**Feeding WebSocket messages to Claude (Python Agent SDK)**

For events that arrive over a WebSocket, the Python Agent SDK lets Claude receive every text frame as its own event instead of polling. The mechanism is the `ws` source of the `Monitor` tool, the tool that runs background sources. It is available only from Claude Code v2.1.195 onward, and it is used in place of the script-based `command` source. The connection details take this shape:

```python
{"url": str, "protocols": list[str] | None}
```